**The `pdf` skill in the Claude API (Python, beta)**

`pdf` is the Anthropic-provided Claude Skill that generates PDF documents. The Claude Cookbook notebook "Introduction to Claude Skills" (October 14, 2025) loads it through the `container` parameter of `client.beta.messages.create()` in the Anthropic Python SDK, alongside the code execution tool and three beta flags. In the code, `client` is an `Anthropic` client, and the model is the notebook's default, `claude-sonnet-4-6`.

```python
pdf_response = client.beta.messages.create(
    model="claude-sonnet-4-6",
    max_tokens=4096,
    container={"skills": [{"type": "anthropic", "skill_id": "pdf", "version": "latest"}]},
    tools=[{"type": "code_execution_20250825", "name": "code_execution"}],
    messages=[
        {
            "role": "user",
            "content": "Create a professional invoice PDF for $500 consulting services",
        }
    ],
    betas=["code-execution-2025-08-25", "files-api-2025-04-14", "skills-2025-10-02"],
)
```